**Claude for Microsoft 365 in Claude for Government: how the add-in reaches users**

Claude for Microsoft 365 is an Office add-in. When a user is editing an Excel workbook, a Word document, or a PowerPoint presentation, the add-in opens Claude in a pane beside that file. In Claude for Government the add-in is in early access, and an agency asks its Anthropic representative for access.

Everything in a government deployment centers on the agency's Claude for Government host. Office loads the add-in from that host, and the add-in's sign-in traffic and chat traffic go back to it. Office learns the host's address from the manifest, a small XML file whose job is to tell Office where to load the add-in from.

The manifest is also the means of distribution. The public add-in store is unavailable to Microsoft 365 Government tenants, so a Microsoft 365 administrator uploads the manifest in the Microsoft 365 admin center and assigns it to users. It installs Claude in Excel, Word, and PowerPoint, and it requests permission from Office to read and change the open document. That permission is how Claude edits the file a user is working in.

Two labels appear after deployment. The admin center and Office list the add-in under the name **Claude for Government**, while the button on the ribbon reads **Claude**.

A similarly named feature, the Microsoft 365 connector, is not part of the add-in. The connector lets Claude Desktop read an agency's Outlook, OneDrive, SharePoint, and Teams content, and it is set up separately.